**We serve the Zoom Probe SDK's JS and WASM files through a CDN. How do we keep users from getting stale copies when we ship an update?**

The upgrade checklist in the partner-built Zoom plugin for Claude (in Anthropic's knowledge-work-plugins repository) gives two steps for this. First, add a cache-busting strategy for JavaScript and WebAssembly (JS/WASM) updates, meaning a way to make caches fetch the new files; it names asset fingerprinting or versioned URLs as the options. Second, confirm how cache invalidation behaves in both the CDN (content delivery network) and the browser, and do so before production rollout. These are the last two items on the plugin's Probe SDK checklist.